**Easy samples hide the value of higher effort**

Results on easy tasks change the least as effort rises, which means a test built only from easy requests tends to make the settings look alike. The place where extra effort pays for itself is the difficult end of the workload. Anyone choosing requests to compare Claude API effort settings should add a task they already know is tough. That known hard case is a recommended part of an effort sweep's sample.